After a cleanup, the request builder of a horoscope newsletter no longer sets `temperature` or `top_p`. One line remains that gives `top_k` a custom value, and the developer assumes that a single leftover setting is too minor to affect whether Claude Haiku 4.5's output stays marked as AI-generated.

That assumption is wrong. Exactly three sampling parameters can affect Anthropic's text watermark: `temperature`, `top_p`, and `top_k`. They do not have to be changed together. A non-default value on any one of them means the output might not carry the watermark. The rule covers Claude Opus 4.6, Claude Sonnet 4.6, Claude Opus 4.5, Claude Sonnet 4.5, Claude Haiku 4.5, and Claude Opus 3.

Since the newsletter relies on the watermark, the `top_k` line has to go as well, leaving a request that omits all three parameters.